Every two weeks, Kwame, a delivery manager, writes a status note on the security work his teams track in the Conviso Platform. He lists the projects, mentions the assets involved and adds links so that readers can open the originals. He checks whether an assistant could reach all of those pieces.

The Conviso MCP Server, listed as a plugin in the Claude marketplace, exposes the platform to MCP clients, applications that call an MCP server's tools. For projects and assets its listed tools include:

```
get_projects
get_project
get_project_types
get_project_statuses
get_asset
get_assets
```

It also lists two URL tools:

```
create_project_url
create_issue_url
```

The four project tools and two asset tools correspond to the body of Kwame's note. The URL tools, one named for projects and one for issues, correspond to his links.